**Is claude.ai/design going away? A coworker said I should get my projects out of there.**

Your coworker is right. Claude Design now lives inside Claude, and the standalone Claude Design site at claude.ai/design closes on December 14, 2026. Nothing stops you from working in the standalone version until that date, since it stays accessible right up to the closure. Before December 14, 2026, though, you should either move the projects you care about into Claude or download them.